**Handling a billing cut after streaming has started**

An exception handler keyed to HTTP `402` leaves a gap when your app streams `/v1/messages` replies billed to customers through Claude Platform OAuth linked billing (beta). Once Claude starts replying, the Claude API has sent status `200`, and a later billing problem cuts the reply from inside the stream. The Anthropic SDK's `402` class, for example `AnthropicPaymentRequiredException` in C#, won't catch it. Look among the streamed events for an `error` event, confirm that `error.type` is `billing_error`, and read `error.details.error_code`, which holds `linked_organization_billing_unavailable`.